**Q: I've packed my local MCP server into a .mcpb file. How do I sign it, and how does someone install it?**

Signing is one command, and installation is a drag and drop. The build-mcpb skill in the mcp-server-dev plugin signs a bundle for distribution with `npx @anthropic-ai/mcpb sign` followed by the path of the `.mcpb` file:

```bash
npx @anthropic-ai/mcpb sign dist/local-files.mcpb
```

Here `dist/local-files.mcpb` is the skill's example path, so substitute your own bundle's location. To install it, drag the `.mcpb` file onto Claude Desktop. An MCPB bundle packages the server with its runtime, so the person installing it needs no Node, Python or other toolchain.